Primary Owner or Owner access for the Claude organization is required to enable Salesforce in Claude, the beta plugin that brings Salesforce data and workflows into Claude. The requirement covers both parts of the Claude-side setup: choosing the plugin's installation preference and connecting the Salesforce MCP connector. These tasks come after a Salesforce admin has requested access to the plugin and completed Salesforce's setup instructions.